**Why does `agent.thinking` not stream any text fragments?**

*I put `agent.thinking` in `event_deltas[]` on the Bedrock thread stream, expecting the reasoning to stream in fragments like messages do. All I get is a start. Is something broken?*

Nothing is broken. On Stream Session Thread Events, in the Managed Agents beta on Amazon Bedrock, the `agent.thinking` preview is start-only. It is a signal that the agent has begun extended thinking, and the `agent.thinking` event itself concludes it. The `content_delta` fragments you have in mind belong to the other value, `agent.message`.

A reasonable use is a "thinking" indicator that turns on at the start signal and off when the `agent.thinking` event arrives. If the model request ends early through an error or interrupt, no final event comes, and `span.model_request_end` closes the preview.